A variant that "wins" on accuracy in a Claude app eval is a version of the app, such as one with a rewritten prompt, whose overall share of correct answers is higher. The win can be misleading. That variant may have quietly given up recall (finding actual positives) for precision (being right when it flags something), or moved the false-positive rate. One accuracy or pass-rate number conceals such a trade.